# Worked example: attaching a Bundle to a Slack channel with Terraform

The Anthropic Terraform provider (`anthropics/anthropic`, in public beta) manages an Anthropic organization as code. Its `anthropic_beta_claude_tag_bundle_target` resource stands for a single attachment: one Bundle joined to one Slack channel or to one Slack workspace. Anthropic's documentation notes that more types of target can be added.

The reference example attaches a Bundle to a channel:

```terraform
resource "anthropic_beta_claude_tag_bundle_target" "example_beta_claude_tag_bundle_target" {
  bundle_id        = "capp_011CZkZjLP1cWxj5EtMmdgbq"
  slack_channel_id = "slch_01SvpyRQK3nN6eH9uhRA7n1q"
  type             = "slack_channel"
}
```

**The first line, `bundle_id`.** This required string names the Bundle being attached. Bundle identifiers begin with `capp_`.

**The second line, `slack_channel_id`.** The schema lists this string as optional. It names the destination channel and begins with `slch_`. Two identifiers are easy to confuse here: the value to supply is the channel object's `id`, and Slack's own `channel_id` is the wrong one.

**The third line, `type`.** This is the other required string. It has two available values, "slack_channel" and "slack_workspace", and the example uses the first because its target is a channel.

None of the three arguments in this block can be updated in place. Suppose the configuration is applied and someone later edits `slack_channel_id` to point at a different channel. Terraform then replaces the resource, which means it destroys the existing attachment and creates a new one. Editing `bundle_id` to name another Bundle, or switching `type` from one value to the other, has the same effect.